`ap-processor`, a skill in Anthropic's Small Business plugin, does not create purchase orders (POs) in the ledger, according to the plugin's `restock` skill. It reads them when a bill arrives in order to run the three-way match, which compares the bill against the PO against the receiving ticket. What it needs from a `restock` run is a coded record sitting where that match will look for it.